**Which credential should a linked Console org with EFS use for its Activity Feed, and could it see our sister orgs too?**

Use a Console Admin API key (`sk-ant-admin01-...`) created after the organization accepted the Enterprise Frontier Safeguards (EFS) and Enterprise Data Controls terms. The timing matters: a key that existed before acceptance can fail on the Claude Compliance API with "Insufficient scope: Activity Feed" or "Key not restricted to the organization".

Sister organizations stay out of view. A linked organization sits under a parent organization alongside others, but the new key is restricted to yours and can't read the other organizations under that parent. An organization admin creates the key on the Admin keys page of the Claude Console, at `platform.claude.com/keys/admin-keys`.